**Our chat app includes the user's spreadsheet with every turn, just in case. On most turns Claude answers without running anything. Are those turns using up code execution hours?**

They are, if the request is one where code execution is billed by time. The code execution tool on the Claude API runs in a sandboxed container, and files included in a request are preloaded onto that container. Because of the preload, execution time is billed even when Claude never calls the tool, and execution time has a 5-minute minimum. Requests that also include `web_search_20260209` or `web_fetch_20260209` (or later) are the exception, since code execution there costs nothing beyond tokens. Otherwise, include the spreadsheet only on the turns that might need it.